A `role_type` of 1 marks the person whose browser session is being shared during Zoom co-browsing. That side of the session is added through website integration, with a choice of two distribution methods, CDN or npm. According to the zoom-cobrowse-sdk reference skill in Anthropic's knowledge-work-plugins repository, this is the customer role of the Zoom Cobrowse SDK, as opposed to the agent who views or assists.